**Asana tools for users and search in Claude**

Users and search both have entries in the tool list that claude.com publishes for connecting Claude to Asana. Search is represented by `search_objects`, which appears separately from the task-named `search_tasks_preview`. Two names refer to users: `get_workspace_users`, which mentions the workspace, and `get_user`. The marketplace page that lists all of these belongs to the Asana connector, whose purpose is coordinating tasks, projects and goals.